**Q: I'm writing a switch statement for the `updates` array on environment update events in the Claude Compliance API. What cases do I need?**

A: You need nine cases. In an `environment_updated` activity from `GET /v1/compliance/activities`, every entry in `updates` describes one field-level change, and its `type` says which kind it is:

- `name`
- `description`
- `visibility`
- `network`
- `metadata`
- `init_script`
- `environment_variables`
- `packages`
- `products`

The shapes differ between cases. A `name` or `description` entry has only its `type`, while a `network` entry has required `previous_value` and `current_value` fields plus several optional ones. Because `updates` is an array, loop over its entries rather than reading a single change.